Prompt caching, batch processing and model choice are all cost levers on the Claude API, but their existence does not tell a team which ones will save money. The workload's shape settles that. A developer learns the shape by measuring it if the organization has access to usage reports, and otherwise by studying the request-building code and estimating. Measurement is the better route, and the interface that provides it is the Usage and Cost Analytics API.